Model switches made from the Claude mobile app or claude.ai changed in Claude Code 2.1.332 (November 25, 2026). Such a switch keeps the effort level that the user saved for the previous model. This carry-over happens when no effort level is saved for the new model.